The adaptation speed criterion tells a support team how quickly Claude handles new categories or changing ticket patterns in a routing system. Testing it means introducing new ticket types and measuring how long the model takes to reach satisfactory accuracy on them. More than 90 percent is one example of a satisfactory level. The suggested goal is for adaptation to happen within 50–100 sample tickets.